At a game studio, the platform team streams Cowork and Claude Code activity into its own collector with OpenTelemetry logging. Asked what a particular tool call returned, the team finds a size, a success flag and a file path, but no text.

That matches what OpenTelemetry logging captures. User prompts and assistant responses are included, subject to content-capture settings. Tool inputs arrive as truncated summaries, tool results as metadata such as size and success, and files as paths. Claude Code alone adds an option: it can capture tool result content and file contents through an optional, size-capped setting.

The studio can turn on that setting for Claude Code. For session content in general, Anthropic recommends the Compliance API, available to Claude Enterprise organizations. Its transcripts carry tool inputs and tool result text, truncated to 10,000 bytes each by default, with up to about 1 MiB on request.